**Where the time passes while a slow tool runs**

With async tools on the Claude Messages API, minutes can pass between two requests with no connection open. After Claude calls the `wait` tool, the application simply delays its answer, provided that a call is running and `wait` was the response's only tool call. It replies as soon as a running call produces a result, a user message comes in, or the time limit is reached, whichever happens earliest. This delay on the application's side is called holding the wait call.